Six checks come before a CLAUDE.md update is finalized. Two concern accuracy: any commands must have been tested and work, and file paths must be correct. Two concern relevance: every addition has to be specific to the project, with no generic advice or obvious information. The last two ask whether a new Claude session would find the text helpful and whether it is the most concise way to express the information. Together they form the validation checklist of the claude-md-improver skill in Anthropic's claude-plugins-official repository.